# Help desk questions: Claude Desktop managed by the Enterprise Admin Console

These answers cover Claude Desktop 3P deployments in which Anthropic hosts the configuration and the app sends model requests to the organization's inference provider.

**How can I tell which configuration a device loaded?**
Have the user choose **Help > Troubleshooting > Generate Diagnostic Report** in Claude Desktop, which shows where the app read its configuration from.

**A restriction applies on most laptops but not on one. Why?**
Check the app version. Settings take effect only on Claude Desktop releases that support them, so an earlier release doesn't get a new restriction until it updates. The configuration changelog gives the release that introduced each key.

**The app says "Couldn’t load your organization’s configuration". What should the network team look for?**
They should look for a proxy or web filter responding instead of `api.anthropic.com`, for example by returning a 403 block page.

**We unblocked the host after "Can’t reach api.anthropic.com". Does the user have to do anything?**
Restoring access is the fix, and the app tries again in the background. To trigger an immediate retry, the user quits Claude Desktop and reopens it.

**Sign-in fails with a message that the browser couldn't be verified. Which hosts are missing?**
The network has to allow `captcha.claudeusercontent.com`, `hcaptcha.com`, and `*.hcaptcha.com`.

**A user clicked Restart, yet the app is still standard Claude Desktop. What next?**
An administrator first checks that the console's **Connection** page was saved. The user then quits and reopens the app, and restarts when prompted.